For an online course on building agents, an instructor drafts a true-or-false question: "The retention status and the HIPAA status of Claude's hosted agent product have identical fine print." Both are marked "Not eligible", so she first keys the answer as true.

The answer is false. Claude Managed Agents, which is in beta, has two data handling statuses that agree in their headline and differ in their exceptions.

Zero data retention (ZDR): not eligible, except for self-hosted Managed Agents under Legacy ZDR. Sessions are stateful resources, and transcripts persist until you delete them.

HIPAA: not eligible, and this applies to all Managed Agents sub-features.

Her answer key can explain it in one line: a self-hosted deployment under Legacy ZDR is carved out of the ZDR rule, while nothing is carved out of the HIPAA rule. Both statuses cover `/v1/agents`, `/v1/sessions` and `/v1/environments`.